**Security Considerations in the plugin-dev MCP server types reference**

`server-types.md` is a reference file in the mcp-integration skill of the plugin-dev toolkit, which lives in the GitHub repository anthropics/claude-plugins-official. It describes the kinds of Model Context Protocol (MCP) server that Claude Code plugins can use. Its security guidance appears under the heading "Security Considerations" and is divided into three areas. Stdio security concerns servers that run locally as child processes, network security concerns encrypted connections and certificates, and token management concerns how credentials are supplied and maintained.